Technicians at an elevator-maintenance firm use an app that sends Claude a wiring diagram image and a service manual before every question. The app re-exports the diagram from a drawing tool on each call, and the manual template sometimes gains an extra line. The savings the developer expected never show up.

Claude prompt caching only produces a hit when the prompt is 100 percent identical, including all text and all images, up to and including the block marked with `cache_control`. A slightly different image or one added line in that stretch means a miss. The fix is to export the diagram once, freeze the manual text, and send those same contents every time. If the app uses explicit breakpoints, meaning `cache_control` placed on individual content blocks in the Messages API, the markers must also sit in the same locations on every call.